**Is editing the system prompt mid-conversation just a cache miss on the Claude API, or can something actually fail?**

It can fail on models with preserved thinking. On those models, editing the system prompt, the tools or an earlier message does more than invalidate the prompt cache: it also invalidates the thinking blocks that come after the edit. A request that sends those blocks back can get a 400 error. Modifying a tool definition or adding the web search tool are examples of edits that trigger this.

The way to avoid the error is to leave the existing content as it is and change tools or instructions by appending a message to the conversation instead of rewriting what came before.